An auditor's spreadsheet mixes huge token quantities, tiny dust balances and blank cells, all with long ragged decimals. She wants one consistent way to read them.

The discrepancy report from the tres-asset-balance-validation skill, in the TRES Finance plugin for Claude Code, compares TRES Finance and DeBank balances under fixed formatting rules. Token amounts have at most 3 decimal places. Amounts of 1,000 or more get comma separators (`846,492.356`), amounts below 1,000 get 3 decimals (`0.386`), amounts below 0.000001 use scientific notation (`3.54e-07`), and null or missing values show an em dash `—`. The skill supplies this function:

```javascript
function formatAmount(n) {
  if (n === null || n === undefined) return '\u2014';
  if (Math.abs(n) < 0.000001) return n.toExponential(2);
  if (Math.abs(n) >= 1000) return n.toLocaleString('en-US', {minimumFractionDigits: 2, maximumFractionDigits: 3});
  return n.toFixed(3);
}
```